**My `url_policy` misses redirects. How do I apply it inside my browser driver? (Anthropic Python SDK)**

Intercept requests in the driver and run the policy yourself. With `browser_toolset_20260801`, the SDK gives `url_policy` only the address the model asks `navigate` to open. The toolset doesn't expose the policy, so keep a reference in your constructor:

```py
self._policy = options.get("url_policy")
```

Then call it from your request handler:

```py
self._policy(BetaURLContext(), url)
```

`BetaURLContext` comes from `anthropic.tools.browser`. An async policy must be awaited, or it refuses nothing. Abort the request on any exception. When the request you refuse is a navigation that a page started, report it as a `BetaNavigationRefused()` state change, among the changes your driver returns from `_browser_state`.